A board-game designer fixed a scoring rule in her rulebook file at 2:10. At 2:12 the fix was gone. Her playtest agent, built on the Claude API, had read the file earlier, prepared its own clarifications and written the older text back through a shell command.

What is missing is a staleness check, a test that the file is unchanged since Claude last read it. Bash can't enforce that invariant, because the harness that handles Claude's tool calls receives only an opaque command string. A dedicated `edit` tool can enforce it. The developer's implementation compares the file's current state with its state at Claude's last read and rejects the write if the two differ. With that tool in place, the 2:12 write would have been refused and the corrected scoring rule would have survived.